**Security by design in agentic coding**

Anthropic's guide "Scaling agentic coding across your organization" includes a chapter titled "Security first: protecting your codebase." Its starting claim is that security is foundational to adopting agentic coding and cannot be treated as optional. Traditional development places the security review at the end. Agentic tools, the guide argues, call for security-by-design thinking from day one.

The guide is also clear about the limits of Claude Code, the agentic coding tool it discusses. Claude Code can help a team write more secure code, but Anthropic recommends running it alongside the security tools the team already has, rather than replacing them.

Two of the guide's practices put security in place before any code is generated.

The first is policy-as-code enforcement, which means stating explicit security policies in CLAUDE.md files so that Claude Code can reference them. The guide offers three sample policies: "All database queries must use parameterized statements," "API endpoints require authentication middleware," and "No hardcoded secrets in configuration files."

The second is a security pattern library, a repository of approved security patterns that Claude Code can consult. Authentication logic is the guide's illustration: instead of letting Claude Code improvise it, the team supplies tested, compliant examples for Claude Code to follow.

The two practices give Claude Code different kinds of reference material. A CLAUDE.md policy states a rule in words, such as the requirement for authentication middleware on API endpoints, while the pattern library supplies approved examples to follow. The team's existing security tooling stays in place in both cases.